A podcast producer records interviews over Zoom and is sketching a status dashboard. He wants it to show every stage a recording passes through, including breaks in the middle of a session and cleanup afterward, and he needs the full set of signals before he designs the screen.

The webhooks reference in the Zoom plugin, a partner-built Claude plugin in anthropics/knowledge-work-plugins, lists seven recording events. Each is a notification that Zoom sends for one action:

- `recording.started`
- `recording.stopped`
- `recording.paused`
- `recording.resumed`
- `recording.completed`
- `recording.trashed`
- `recording.deleted`

The first four describe capture: starting, stopping, pausing and resuming. `recording.completed` means the recording is ready for download. `recording.trashed` means it moved to the trash, and `recording.deleted` means it was permanently deleted. The producer gives his dashboard one status label for each of the seven names.